**Our university has no registration number that I can find. Are we stuck on the Anthropic application from our vendor's link?**

No. Universities that apply from a vendor's link, for zero data retention or Enterprise Frontier Safeguards (in beta), can skip the registration number and give an accreditation ID. For a private university, that is the only change. A public university adds a government web page that names it, and it may also leave out the finance figure and the majority owner.

Check which entity is really applying, though. A separate legal entity still has to give its registration details, and so does a lab, enterprise, or fund that a government owns or controls.